A proposed pruning job at a staffing agency would delete every Claude add-on missing from the build pipeline's manifest, on the theory that anything unlisted is leftover junk. A reviewer asks whether that theory holds.

It does not. The Plugins API, available to Claude Enterprise organizations only, inventories more than pipeline uploads. Members and administrators can add plugins in claude.ai, so `GET /v1/organizations/plugins` might return plugins that no pipeline created. An entry absent from the manifest may be something a recruiter or an administrator added deliberately, so the job should flag such entries for a person instead of sending `DELETE /v1/organizations/plugins/{plugin_id}`.

The mismatch also runs the other way. Plugins that Anthropic publishes are not inventoried, so they never appear in the list. Their usage is reported by the Analytics APIs.